When the API no longer accepts a beta value configured on a Terraform-managed memory, the documented fix is to correct the list and then run `terraform apply -refresh=false`. Editing only that list does not replace the resource, since the update happens in place. The `anthropic-beta` header always includes `agent-memory-2026-07-22`, alongside any values set at the provider level. Resource-level additions come from the optional `betas` argument of `anthropic_beta_memory` in the Anthropic Terraform provider.